A gateway, proxy, or server that skips the audience (`aud`) check will accept any token from your tenant, so the check is mandatory when Claude Desktop on third-party (3P) authenticates with a user's own token. In this setup the token comes from the organization's OpenID Connect provider and travels as the Bearer credential. To configure it, set `inferenceCredentialKind` to `external-idp`, register at the provider the redirect URI that matches your `inferenceIdpAuthFlow`, and describe the provider in the `inferenceIdpOidc` object, supported since version 2.7032.0.